**Q: Our context estimator, written for Claude Opus 4.1, skips thinking blocks from previous turns. Still accurate for Claude Opus 5.6?**

No, it will undercount. Claude Opus 4.1 strips thinking blocks from earlier turns, so ignoring them matched that model. Claude Opus 5.6 keeps those blocks in context, and they count as input tokens.

Update the estimator so that earlier-turn thinking is part of the input total for multi-turn conversations. Since you're starting from Claude Opus 4.1, the tokenizer also differs: the same text can take up to about 35 percent more tokens on Claude Opus 5.6. Compare your client-side numbers with token counting after you make both adjustments.